# Questions from a researcher partway through a review with Claude

*What does a reading sequence from Claude look like?*

Claude Academy's example on the gut-brain axis shows one. Claude selected 42 papers from PubMed, made up of 12 systematic reviews, 18 randomized controlled trials (RCTs) and 12 mechanistic studies. It scheduled Foundation Papers for Week 1, Mechanism & Evidence for Weeks 2-3, and Gap Analysis for Week 4, and delivered the plan as a Word document called a research roadmap.

*I'm in the middle of my plan and one population is barely covered. Can the roadmap be extended?*

Yes. Name the gap, whether it is a population, a mechanism or an intervention, and ask Claude to search PubMed for papers that address it specifically. In the same prompt, ask Claude to evaluate what it finds, add the most relevant papers to your roadmap, and show where they belong in your reading sequence.

*I suspect newer studies emphasize something different from older ones. How can I test that?*

State the claim and ask Claude whether it holds across your papers. Claude examines whether the trend is genuine or a coincidence, and it identifies exceptions and papers that run against the pattern.

*I had collected many papers in Google Drive before I started. Must I upload them one by one?*

No. With the Google Drive integration connected, Claude can search that collection directly, with no manual uploading. It can identify which papers you have already read and place new findings alongside the library you already have.